# Postmortem: A Failed Rehearsal of a Second Route to Claude Sonnet 5

**Summary.** A team that calls Claude Sonnet 5 through the Claude API rehearsed a backup route on AWS. The rehearsal was stopped after two defects appeared in the backup configuration.

**Defect 1: a leftover sampling value.** The backup settings were copied from an older project and contained `top_k`. Claude Sonnet 5 returns a 400 error when `temperature`, `top_p`, or `top_k` is set, and a smoke test of those settings on the Claude API produced exactly that error. The value was deleted.

**Defect 2: one ID assumed for everything on AWS.** The lookup table gave every AWS platform the `anthropic.` prefix. Three AWS platforms offer the model, and each has a different ID. The corrected Python table covers all seven platforms where Claude Sonnet 5 is available:

```python
SONNET_5_IDS = {
    "Claude API": "claude-sonnet-5",
    "Amazon Bedrock": "anthropic.claude-sonnet-5",
    "Amazon Bedrock (bedrock-runtime)": "global.anthropic.claude-sonnet-5",
    "Claude Platform on AWS": "claude-sonnet-5",
    "Claude Models on Google Cloud (Google managed)": "claude-sonnet-5",
    "Claude Models on Google Cloud (Anthropic managed)": "claude-sonnet-5",
    "Microsoft Foundry": "claude-sonnet-5",
}
```

Prefixes belong to the two Amazon Bedrock entries alone. Claude Platform on AWS takes the same plain ID as the Claude API, as do Microsoft Foundry and both Google Cloud options.

**Follow-up actions.**

- Add a configuration check that rejects all three sampling parameters whenever the model is Claude Sonnet 5.
- Key the ID table by full platform name rather than by cloud vendor.
- Replace the hand-typed limit constants found in the same file. The Models API lets code query the limits and capabilities of Claude Sonnet 5 programmatically.